**New here. Right after my very first plugin upload, a `marketplace_created` event showed up, and I never created a marketplace. Did I break something?**

Nothing is broken. In Claude Enterprise, the first upload creates the library marketplace, and the Compliance API Activity Feed records that as `marketplace_created`.

Two related events may appear later:

- `marketplace_updated` is emitted when a marketplace's default installation setting changes, or when an administrator or owner starts a synchronization in claude.ai.
- `marketplace_deleted` is emitted when a marketplace is deleted in claude.ai together with its plugins. That one event covers everything, and the plugins get no deletion events of their own.